**Why a Sonnet session moved to Opus**

A Claude Tag session in Slack that was running on Sonnet may show up on an Opus model after someone asked for more speed. The reason is that fast mode, the higher-cost option for quicker output, works on Opus models, so the `!fast` command switches a non-Opus session to the newest Opus model available to that user. Sessions that started on Opus aren't switched. Being on Opus doesn't guarantee a speedup, though; that particular Opus version has to support fast mode.